**Q: What do I type to get a funding digest from the S&P Global plugin?**

A plain-language request works. The funding-digest skill in the partner-built S&P Global plugin, published in the anthropics/financial-services GitHub repository, produces a one-page PowerPoint slide on recent funding rounds using S&P Global Capital IQ data. Its example prompts include "Give me a weekly deal flow digest for AI and fintech", "Summarize this week's funding in biotech", "What happened in venture this week across all sectors I follow?" and "Quick deal flow slide for climate tech this month". These examples range from a single sector to every sector that the user follows, and from one week to a month.